# Retrieving an Organization Invite with the Claude API

The Claude API includes an endpoint named Get Invite, whose job is to retrieve one organization invite when the caller knows that invite's ID. It is a read operation, made with the HTTP method GET on this path:

```
GET /v1/organizations/invites/{invite_id}
```

The braces mark a path parameter, which is a value placed inside the URL itself. Get Invite has exactly one, `invite_id`. It is a string, and it holds the ID of the invite to retrieve. For an invite whose ID is `invite_015gWxCN9Hfg2QhZwTK7Mdeu`, the path becomes `/v1/organizations/invites/invite_015gWxCN9Hfg2QhZwTK7Mdeu`.

What comes back is an `OrganizationInvite` object, the API's representation of a single invite. The example 200 response for the endpoint is a JSON object with ten fields:

- `id`
- `accepted_at`
- `created_by`
- `email`
- `expires_at`
- `invited_at`
- `rbac_group_ids`
- `role`
- `status`
- `type`

Because the ID is part of the path, Get Invite suits a situation in which a program already holds an invite ID and wants the details of that one invite. A script that has stored the ID can place it in the URL, send the GET request, and read fields such as `status`, `role` and `email` from the `OrganizationInvite` object that the Claude API returns.